Halfway through rehearsing a fundraising pitch, a nonprofit director notices that her argument jumps from the problem to the budget with nothing in between. Her usual fix takes several steps: switch to a browser, draft some text, return to PowerPoint, create a slide, and format it by hand.

Claude for PowerPoint shortens that routine to a description. In Claude's built-in chat inside PowerPoint, she describes what is missing from the argument, and Claude fills it in. This is a common way to work with the product, and it replaces both the browser drafting and the manual formatting of a new slide. Whether the gap needs a whole slide or one extra bullet on a selected slide, Claude matches the deck's existing formatting.